Combined, prompt caching and input trimming (image resizing plus tool search) removed 88% of the cost of Anthropic's 20-issue triage job on Claude Sonnet 5. The job cost $3.36 USD a run with caching off and $0.42 USD a run with both levers on. The 88% is a rounded figure: the unrounded means give 87.5%. The result belongs to this one agent job, priced at Claude Sonnet 5's list prices, and the $0.42 USD is a mean of three runs made on August 19, 2026.